**Can I mark the whole job green once the batch has ended?**

*Our dashboard flips to "success" as soon as `ProcessingStatus` reads `"ended"`. I've always treated that as meaning every Claude request in the message batch went through. This is C#, if it matters.*

That reading is too generous. A batch with `ProcessingStatus` of `"ended"` can still contain individual requests that errored, were canceled or expired. The outcome lives on each result, so check `item.Result` one item at a time with the `TryPick...` methods of the Anthropic C# SDK:

```csharp
var allOk = true;
await foreach (var item in client.Messages.Batches.ResultsStreaming(batch.ID))
{
    if (!item.Result.TryPickSucceeded(out var ok))
    {
        allOk = false;
    }
}
```

To say why an item didn't succeed, use `TryPickErrored`, `TryPickCanceled` and `TryPickExpired`.